Login import for the Claude Cowork built-in browser copies saved logins from a user's own browser into the browser inside Claude Desktop, and its support depends on the operating system. On macOS, it works from Chrome, Edge and Firefox. On Windows and Linux (beta), it works from Firefox. Import from Safari isn't available. Users whose browser isn't supported can still sign in to sites as they go inside the built-in browser.